Gabriel built a progress panel for plugin installation in his Claude Code wrapper. It closes as soon as one marketplace finishes, and it displays a blank label on some updates.

He is mixing two levels of `status`. Claude Code emits `system/plugin_install` events in the `stream-json` output of `claude -p`, its non-interactive mode, when `CLAUDE_CODE_SYNC_PLUGIN_INSTALL` is set and marketplace plugins install before the first turn. The `status` field takes four values:

* `started` and `completed` bracket the overall install.
* `installed` and `failed` report individual marketplaces.

The optional `name` field holds the marketplace name and is present on `installed` and `failed`. The optional `error` field holds the failure message and is present on `failed`.

Gabriel should open the panel on `started`, add a named row for each `installed` or `failed` event, show `error` for failures, and close on `completed`.